Legacy Zero Data Retention, shown as the **Legacy ZDR** card in the Claude Console where it's listed, is one destination for a workspace that is leaving a customer-owned bucket. Selecting the card takes that workspace off Enterprise Frontier Safeguards (EFS), which is in beta. On Claude Models on Google Cloud (Anthropic managed), using EFS again afterward means creating a new workspace on the **Enterprise Frontier Safeguards** card. The card selection is made on the workspace's Data retention page.